Sofia, an operations engineer, wants Claude to work with shell commands in her automation project. She has started inventing a tool of her own called `run_shell` and drafting a schema for it.

The Claude Messages API already has a defined entry for this, the bash tool. Sofia declares it in the `tools` array of her `POST /v1/messages` request with two fixed values, a versioned `type` of `"bash_20250124"` and a `name` of `"bash"`:

```json
[
  {
    "type": "bash_20250124",
    "name": "bash"
  }
]
```

The name is not hers to choose. It is the literal string `bash`, which is how the model calls the tool and how it appears in `tool_use` blocks. The entry has no `input_schema` field for her to write. Its other fields, such as `cache_control`, `defer_loading` and `strict`, are optional.